**Q: I had it in my head that Claude Platform's data residency controls are still experimental. Is that right, and do they work with zero data retention?**

Data residency has stable status. The feature covers two settings: inference geo, for where model inference runs, and workspace geo, for where data is stored at rest and where endpoint processing happens. It is stable on the Claude API, Claude Platform on AWS, and Claude Models on Google Cloud (Anthropic managed), although the last two don't let you configure workspace geo, and the Google Cloud offering also fixes the workspace's inference geo settings.

The feature is also eligible for zero data retention (ZDR). That eligibility has a condition attached: restrictions apply to Covered Models.